The world fact agent is a part of Emem, a plugin in the Claude marketplace that offers memory for AI agents. Emem's listing says that a user can ask this agent about any place. It also says that every number can be cited by a token, a reference to that number which another agent checks offline.